**Batch items with the enforcement field unset**

The Message Batches API never fails an item on the preserved-thinking check while the `drop_block`/`error` field is unset. The check, which runs on models such as Claude Fable 5.1 and Claude Haiku 5.5, tests whether each replayed thinking block still matches the conversation that produced it. For a batch item with no setting, failing blocks are dropped or, on some models, can be let through, and no diagnosis header is sent. An item fails on this check only if its request sets `"error"` explicitly.